**Three paragraphs where a verdict and a reason would do**

A ticket-triage application gets wordy answers from Claude, and that visible output accounts for much of its spend. Each need maps to a control on the Claude API. An early way out of a response comes from a sentinel set as a stop sequence. A ceiling in case a reply runs on comes from `max_tokens`, used as a backstop. Most of the reduction, though, should come from an example in the prompt that specifies the output shape.